**Before and after: five assumptions that expired in summer 2025**

Code written against the Claude API in early July 2025 could embed beliefs that later releases overturned. The table pairs each earlier state with what replaced it.

| Area | Earlier state | Change and date |
|---|---|---|
| Text editor tool | Previous versions had some issues. | `text_editor_20250728` (July 28, 2025) fixed some of them and added the optional `max_characters` parameter. |
| Sudden usage growth | A 529 `overloaded_error` occurred. | From the August 11 note, some customers might see a 429 `rate_limit_error` because of acceleration limits. |
| Prompt caching | The 1-hour cache duration needed a beta header. | The header requirement ended on August 13. |
| Request IDs on errors | The `request-id` header carried the ID. | From August 19, the error response body included it as well. |
| Code execution tool | The tool was Python-only. | v2 launched in beta on September 2 and replaced it. |

Two rows deserve more detail. The `max_characters` parameter governed the truncation length when large files were viewed, which gave developers control over how much of a big file was shown. Version 2 of the code execution tool executed Bash commands and manipulated files directly, and those capabilities included writing code in other languages.

The changes differed in what they asked of existing code. The request ID change was additive, since the header remained in place. The 429 change mattered to any handler that treated 529 as the only sign of a sharp usage increase.